Strict instruction following, knowledge work and longer agent tasks on Claude Haiku 5.5 call for `high` effort. Chat, brief tool tasks and simple requests in large numbers can use `low`, the fastest and cheapest choice, with one warning: given a long agent prompt at `low`, Claude Haiku 5.5 more often leaves out a search or a check, or quits early. Going above `high`, to `xhigh` or `max`, needs evals that show better quality, plus a comparison of performance, cost and speed against Claude Sonnet 5.6. The Messages API takes the level in `output_config.effort`.